**I'm putting together my first Claude Code plugin marketplace, working on Windows. How should I write the `source` for each entry so it works for everyone?**

Write it as a plain relative path with forward slashes, for example:

```text
./plugins/my-plugin
```

Forward slashes matter because on macOS and Linux, Claude Code refuses an entry path containing a backslash anywhere after the leading `./`. It also refuses paths that are absolute, climb out of the marketplace with `..`, or are spelled like a network path.

If the path crosses a symlink, keep that symlink pointed inside the marketplace directory. An entry that can't be resolved inside that directory stops the plugin from installing or loading.